**`.claude/commands/` in Claude Code**

`.claude/commands/` is the legacy path for custom commands in Claude Code. It is still supported. The recommended form, however, is a skill, which makes a recurring multi-step prompt reusable. A skill is defined in a `SKILL.md` file; the one for a `/ship` command, for example, is written to `.claude/skills/ship/`.